**Filling in the cost column for a subtitle service**

Before her manager approves a subtitle-cleanup feature, a developer at a video platform must estimate monthly spend. She expects about 100 million input tokens and 10 million output tokens, and she is weighing two models.

The launch prices from December 21, 2026 were quoted per MTok, meaning one million tokens:

| Model | Input | Output |
|---|---|---|
| Claude Sonnet 5.6 (`claude-sonnet-5-6`) | $2 USD | $10 USD |
| Claude Opus 5.6 (`claude-opus-5-6`) | $4 USD | $20 USD |

At those rates, her volume comes to $200 plus $100, or $300 USD, on Claude Sonnet 5.6. On Claude Opus 5.6 it comes to $400 plus $200, or $600 USD. Sonnet 5.6 cost half as much per token in both directions, so for identical token counts its total is exactly half.